**Q: I've never used the Zoom Probe SDK and I like to see the whole road before I start coding. What order do things happen in?**

The probe-sdk skill in the Zoom plugin for Claude (a partner-built plugin in the anthropics/knowledge-work-plugins repository) describes a lifecycle of five steps:

1. Initialize, by creating a `Prober` and optionally a `Reporter`.
2. Permissions and devices, with `requestMediaDevicePermission` and `requestMediaDevices`.
3. Targeted diagnostics, with `diagnoseAudio` and `diagnoseVideo`.
4. Comprehensive diagnostics, started by `startToDiagnose`, which streams live stats until the final report payload arrives.
5. Tear-down and cleanup, with `stopToDiagnose` or `stopToDiagnoseVideo`, `releaseMediaStream` and `cleanup`.

The purpose of the sequence is to find out, before real-time media starts, whether the user, device and network can support an acceptable experience.